**My image is already online. Do I have to download and encode it before asking Claude about it?**

*It feels wasteful to fetch the file in my Python code just to send it back out.*

You can skip that step. The Claude Messages API supports a `url` source type for images: set the source's `type` to `url` and give the address in the `url` field. The block sits in the `content` array of the `user` message, and your question can follow as a `text` block.

```python
import anthropic

message = anthropic.Anthropic().messages.create(
    model="claude-opus-5-6",
    max_tokens=1024,
    messages=[
        {
            "role": "user",
            "content": [
                {
                    "type": "image",
                    "source": {
                        "type": "url",
                        "url": "https://platform.claude.com/docs/images/vision-example.jpg",
                    },
                },
                {"type": "text", "text": "What is in the above image?"},
            ],
        }
    ],
)
```